**Manual mode in the Claude tab: provider checks on shell commands**

Manual mode in the Claude tab changed with Claude Desktop v19.39161.1 (2026-12-17). The model provider began checking shell commands even with Auto mode off, and commands that it flagged did not run. The change covered five providers: Amazon Bedrock, Vertex AI, Foundry, Claude Platform on AWS, and Claude Models on Google Cloud (Anthropic managed). On Amazon Bedrock, Sonnet 4.5, Opus 4.1, and older models were excluded.